**Code review: dropping the advisor after the planning turn**

A Python service calls Claude Opus 5.6 (`claude-opus-5-6`) through the Claude API. It uses the beta advisor tool, which lets the request's model consult another model, on the first turn only. In the submitted change, `other_tools` is the tool list without the advisor, and `request_options` carries `model` and the remaining parameters.

```python
text_only = [b for b in response.content if b.type == "text"]
messages.append({"role": "assistant", "content": text_only})

followup = client.beta.messages.create(
    tools=other_tools,
    messages=messages,
    **request_options,
)
```

**Comment 1: the history is filtered.** Multi-turn advisor conversations need the complete `response.content` appended, with `advisor_tool_result` blocks included. Replace `text_only` with `response.content`.

**Comment 2: the beta flag disappeared.** Taking the advisor out of `tools` on a later turn is allowed, and the model just loses the ability to call it for that turn. The earlier result blocks are accepted without error, but the request should keep `betas=["advisor-tool-2026-03-01"]` for that to hold.

**Comment 3: this model enforces the history-editing check.** Removing the advisor edits `tools` and invalidates thinking blocks already in the conversation. On Claude Opus 5.6 the check applies to all accounts, as it does on Claude Sonnet 5.6, Claude Fable 5.2 and Claude Mythos 5.2, so expect a 400. Avoiding it takes `thinking.block_binding.prefix_mismatch_behavior` set to `"drop_block"`, under the beta `thinking-binding-controls-2026-08-01`, on this call and on all subsequent calls.

**Requested change.** Leave the advisor definition untouched for the whole conversation, including its `caching` value, which should be set once. If some work should run without an advisor or with a different one, make that change when a new conversation starts.